**`"drop_block"` in a deliberately broken session**

`"drop_block"`, a value of `thinking.block_binding.prefix_mismatch_behavior`, has the Claude API drop thinking blocks whose earlier content changed and list each in `input_transformations`. A test built on it works as follows. Through your own code, send it and the beta header `thinking-binding-controls-2026-08-01` on each request of a session to a model with preserved thinking, such as `claude-opus-5-6`. Introduce a change, like a `system` prompt on the third request only. Confirm that the blocks sitting after the change are listed. If none are, check that the history holds a thinking block.